Valuing an acquisition or stress-testing a portfolio with Databricks data can take Claude through several steps, mixing SQL queries generated by Genie, organization-defined functions and semantic document searches. A user facing that kind of complex question benefits from seeing the intended sequence up front and reviewing it. The tip for the Databricks integration is therefore to request a plan from Claude first and check its proposed approach.